# How to use the Fable launch week on Claude Pro or a standard Team seat

On Pro plans and standard seats on Team plans, Fable models ordinarily run on usage credits. For the Claude Fable 5.2 launch, Fable 5.2, Fable 5.1, and Fable 5 are included in your weekly usage limits from November 9, 2026 through November 16, 2026 at 11:59 pm PT.

1. **Pick the model yourself.** The offer leaves your default model as it is, so choose a Fable model in the model picker.
2. **Track the allowance.** Up to 50% of your weekly usage limits can be spent on Fable at no extra cost. Fable 5.2, Fable 5.1, and Fable 5 consume limits faster than other Claude models, so check Settings > Usage.
3. **Know what happens at 50%.** Further Fable usage is billed to usage credits, provided you have them turned on.
4. **Use your reset if you run out early.** A Fable limit reset restores spent Fable usage. You have one if paid billing was in place before November 9, 2026 at 10:00 am PT. On a Team seat, that means the organization's billing, and you must also have joined by then. Under Limit resets, select "Reset for free". Usage returns right away. You may do this before hitting a limit, but you can't undo it.
5. **Finish before the deadline.** The reset expires on November 16, 2026 at 11:59 pm PT, along with the included week.

Afterward, Fable models return to usage credits and no longer draw from your plan's weekly limits. Leftover allowance doesn't carry over.